# Worked example: a path C2 bracket, read from top to bottom

The geometry estimate contract in Anthropic's claude-for-manufacturing plugin includes a YAML example built on sample data. The part is PN-4471-B Rev 2 on path C2, which means that a drawing exists and the model is generated from it, here in Fusion. After the header fields come `model`, `stock`, `datums`, `features`, `setups`, `operations`, `tolerances`, `unreadables`, `questions_for_estimator`, `cost_down_proposals` and `approval`. The last shows `status: draft` with `by`, `at` and `note` all null.

**Model.** This object holds `origin`, `document_ref`, `base_model_ref`, `cad_backend`, `generated_at`, `document_integrity` and `model_checks`. The checks set the bounding box against the drawing and the volume against a hand calculation:

```yaml
  model_checks:
    bounding_box: "2.000 x 1.250 x 0.750 in (model) vs 2.000 x 1.250 x 0.750 in (drawing)"
    volume: "1.687 in3 (model) vs 1.688 in3 (hand calc: block 1.875, less bore 0.147, less four corner fillets 0.040)"
```

**Stock.** A rectangular section is cut from 2.5 in round bar. Adding the 0.050 in cleanup allowance to each side turns 2.000 x 1.250 in into 2.100 x 1.350 in, whose diagonal is 2.496 in. That leaves 0.004 in on the diameter, so `fit_check` records `fits: true` and adds a `flag`: "Any bar at the low end of its size tolerance will not clean up."

**Datums.** The drawing identifies datum A, the bottom face, so A is marked `basis: stated`. Datums B and C appear in the feature control frame for KC-2, a key characteristic, but the drawing does not identify their features. They are assigned from the dimension scheme (B to the long side face, C to the short end face), marked `basis: inferred`, and listed in `questions_for_estimator` for confirmation at Gate 3.